One contract, one invoice and local currency are the billing terms on which a reseller partner sells Claude directly to its customers. A business buying this way has its commercial relationship with the partner. Anthropic describes the arrangement under the label simple invoicing, one of the features of its reseller program for the Claude Partner Network, first launched in Japan and Korea.